# Known, empty, unknown: three answers to "which groups?" in Inference hooks

Inference hooks, a feature limited to Claude Enterprise organizations, send governed requests to an AI security server that you build, and the server replies with an allow or deny verdict. Each request names its principal in an `actor` object, and `actor.groups` reports that user's group membership in one of three states.

**Known members.** A list such as `[{ "name": "Finance" }]` carries one object per group. Groups made in claude.ai appear here, and so do groups that your identity provider provisioned.

**Known to be in nothing.** An empty list is a definite answer: the user belongs to no group.

**Unknown.** A null or missing `groups` field makes no statement about membership. It accompanies every request whose `actor.id` is null, a category that takes in many requests from Claude Tag. It also appears when Anthropic's lookup of the groups fails. A server that collapses this state into the empty list draws a conclusion that the request doesn't support, so the unknown state needs a default policy of its own.

The **Test connection** request exercises the third state. Its `actor.id` is null, which leaves `actor.groups` null or absent. Its `source.application` is `config-test`, a value shared with automatic circuit-breaker recovery checks. Its `source.client`, the kind of app, may be `null` or absent as well. That field needs a default policy too, because a missing value means the app isn't known or isn't one of the listed kinds.

Even the first state has limits. Names aren't unique, so a rule written for `Finance` covers every group with that name. Names can also change, and a renamed group falls out of a rule that still matches the old name.